**Is `disableCORP` in `ZoomMtg.init` the option for developing when my server doesn't send the isolation headers?**

Yes. In the Client View of the Zoom Meeting SDK Web, `disableCORP` is used for development without COOP/COEP headers, which are the `Cross-Origin-Opener-Policy` and `Cross-Origin-Embedder-Policy` headers that make a page cross-origin isolated. The SharedArrayBuffer guide in the partner-built Zoom plugin, part of the anthropics/knowledge-work-plugins repository, ties the option to the page's isolation state:

```javascript
// Client View - use disableCORP for development without headers
ZoomMtg.init({
  disableCORP: !window.crossOriginIsolated,
  // ... other options
});
```

With this pattern, `disableCORP` is true when the page is not cross-origin isolated and false when it is.